A quiet stream from Claude Opus 5.6 has not necessarily stalled. With strict tool use or structured outputs, the output comes in larger pieces and as much as 30 seconds can pass between events. A client that gives up after 10 idle seconds could cut off such a stream, so short idle timeouts should go up. Retry logic needs attention too: compiling a JSON output schema can lead the API to return an error worth retrying, with status 429 or 529.